The Stop button for worktree setup was added to the Code tab in Claude Desktop v1.17377.1 (2026-06-30), together with step-by-step progress. While a session's worktree was being set up, the button let the user cancel a long checkout on a large repository. That release also added a right-click menu in the Terminal pane with three items: Copy, Paste, and Attach selection as context.